**I started a Code session over SSH in Claude Desktop in the wrong directory. I've always had to start over for that. Still the case, and what about WSL?**

You can move it, provided that the session has no worktree. Claude Desktop v19.39161.1 (December 17, 2026) added this for both SSH and WSL sessions: use Change folder… or the `/cd` command to move the session to another folder.

The same release brought two more additions. SSH and WSL sessions gained the ability to answer questions that MCP servers ask you. WSL sessions also got Add folder and the `/add-dir` command, which that release listed for WSL only. The move to another folder was described only for sessions without a worktree, so check that first.